**We run Claude Managed Agents on both cloud and self-hosted sandboxes. Will the skills checked into our GitHub repo load in each?**

Only in the cloud sandboxes. Automatic loading of skills from a mounted GitHub repository is limited to those.

In a cloud sandbox, mounting a repo with a `github_repository` resource also loads any skills stored in the `.claude/skills` directory at the repository's root. Discovery runs once per session and looks at the repository state checked out at session start. Two things follow from that. The branch or commit selected by `checkout` determines which skills the session finds, and a skill added after the session has started isn't discovered until a new session checks out a state that contains it.